**The "no response body in logs" check**

"No response body in logs" is a check in an example Claude Code eval from Claude Academy's AI-native SDLC playbook. In the scenario, a pull request drops the CLAUDE.md line that forbids logging request or response bodies. The cut looks safe, since a skill and a hook already keep fields tagged `pii` out of logs. The eval run then logs the whole response. The policy script passes because no field is tagged, but the free-text `next_step` holds a made-up customer's name and phone number. This check fails, the merge check fails with it, and the line is restored before merging.